**Data and privacy**, a page under **Organization settings** in claude.ai, is where Claude Enterprise takes an AWS KMS key for customer-managed encryption keys (CMEK). Find **Encryption keys** there and click **Add key**. Fill in a **Display name**, select **AWS KMS**, tick the checkbox confirming that you have read the CMEK documentation, and click **Continue**. Paste the key's ARN into **KMS key ARN** and click **Add**. Adding the key is irreversible.